**Q: If a Claude Managed Agents dynamic workflow is working away in the background, how do I see what it's doing?**

Watch the session's event stream. In dynamic workflows, which Anthropic announced in beta for Claude Managed Agents on October 9, 2026, the agent writes a program that sends out many agents in phases and merges their results, and the server executes it in the background as a workflow run. Each of those runs reports through `workflow_run.*` events, meaning events whose names begin with `workflow_run.`, and they arrive on the session's event stream.